A new analyst opens a trial forecast, looks for a list of definitions at the back and finds none. That is by design in Anthropic's clinical-trial-forecast skill (anthropics/life-sciences repository). Its report style guide writes for the audience the request names, by default drug-development decision makers and clinical-development specialists. Such readers get context rather than a primer, so the report does not explain what an estimand or non-responder imputation is. It gives orientation instead: it names the trial and the measurement and says why they are relevant. Each abbreviation is defined once, in place, the first time it appears, and there is no glossary. Only standard terms of art are used, such as Phase 2 dose-ranging study, pivotal trial, estimand and ITT. Invented labels like "decision trial" or "go bar" are never allowed.